About one kilometer is the default rounding for the location that a Claude-made Home Screen widget uses. Such a widget can pass the location to Claude and to allowed sites whether or not the Claude app is open. When the precise position is wanted, the user turns on Exact location on the widget's page. Custom widgets in Claude for iOS are a beta for Pro, Max, and Ultra plans.